An integration engineer at a hospitality group is configuring a no-code HTTP connector that will fetch the people in one staff group. The connector shows an empty table of request headers, and she needs to know which rows to add.

For the Claude API's List Compliance Group Members endpoint, `GET /v1/compliance/groups/{group_id}/members`, two request headers are listed. The first is `anthropic-version`, a string. The second is `x-api-key`, also a string, and it is marked optional.

Anthropic's example request sets `anthropic-version` to `2026-10-21`. It sends no `x-api-key` and carries the credential in an `Authorization` header instead. Following that example, she adds these two rows, with her compliance API key substituted for the variable:

```
anthropic-version: 2026-10-21
Authorization: Bearer $ANTHROPIC_COMPLIANCE_API_KEY
```